Building images for TLS interception adds five prerequisites to the forward proxy setup of a Claude Enterprise MCP tunnel: Docker, cosign 3 or later, a container registry, your choice of certificate option, and your network team's copy of the forward proxy's root certificate authority (CA) certificate. None of the image work applies to a proxy that doesn't intercept TLS. With such a proxy you only set its address, configure it, and continue the deployment.